**After a zoom, which image does a click refer to?**

The full screenshot, always; Claude never gives positions relative to the zoomed image. Your handler therefore needs no zoom offset. It may need a scale factor: if you halve screenshots before returning them, a click at `[400, 250]` maps to `[800, 500]` on the real display. Positions count from the top-left corner of the full-display screenshots you return. In Claude API computer use (`computer_toolset_20260801`), this holds for `coordinate`, `start_coordinate`, `region`, and the text position reported by `cursor_position`, which takes empty input.